**The Claude memory tool: persistence outside the context window**

A language model's context window holds the text of the current conversation and has a finite size. An agent that works for a long time, or across many sessions, gathers more information than it can sensibly carry there. The memory tool on the Claude API addresses this by giving Claude a directory of memory files. Claude can create files in it, read them, update them and delete them, and those files persist between sessions. Knowledge accumulates in the files over time, and none of it has to sit permanently in context.

The pattern this enables is called just-in-time context retrieval. An agent without it would load everything that might be relevant at the start of a task. An agent with the memory tool writes down what it learns and reads a note back only when it is needed. The active context therefore stays on the task at hand, which matters most in long-running sessions that would otherwise overwhelm the window.

On Claude 4 and later models, all of which offer the tool, enabling it changes how a task begins: Claude automatically checks its memory directory first. During the work it saves what it learns under `/memories`, and in later conversations it reads those files to resume earlier work.

Three uses follow from this design. An agent can keep the context of a project across multiple sessions. It can apply lessons from past interactions, decisions and feedback to new tasks. It can also build up a knowledge base over time.